**Q: Beginner question: our app runs in an AWS VPC. What's the AWS feature for linking that VPC to Claude Platform on AWS?**

The feature is AWS PrivateLink. Claude Platform on AWS supports it for connecting your VPC to the platform's endpoint, whose base URL has this form:

```
aws-external-anthropic.{region}.api.aws
```

Claude Platform on AWS is the Claude API operated by Anthropic and accessed through your AWS account, so PrivateLink is available to you without choosing Amazon Bedrock. The platform's authentication options are AWS IAM (SigV4) or a Claude Platform on AWS API key. AWS has an introduction to PrivateLink at https://docs.aws.amazon.com/vpc/latest/privatelink/what-is-privatelink.html.